Stuck on a builder method name while adding Claude to a karaoke bar's song-request bot, a Java developer considers writing a small program that prints every method of a class at runtime.

Two commands find names in the Anthropic Java SDK more quickly. The first searches the class list of the `anthropic-java-core` jar for a term, and the second inspects a class once its name is known:

```
jar tf <anthropic-java-core jar> | grep -i <term>
javap -classpath <jar> com.anthropic.models....
```

The next step is to write the bot's code with the names found and compile it. A wrong member shows up as a `cannot find symbol` error that points at the mistake.

The separate reflection program is best skipped. Its first build is slow enough that many environments push it into the background, which leaves the developer, or a coding agent, trapped in a polling loop.